Compliance comes first and the study population sixth in the opening half of the document. Section 1 is Statement of Compliance, Section 2 is Protocol Summary, and Section 3 is Introduction and Study Rationale. Study Objectives and Endpoints follows as Section 4, Study Design as Section 5, and Study Population as Section 6. These are the first six of 12 section headers in a clinical trial protocol generated by the clinical-trial-protocol skill in Anthropic's GitHub repository anthropics/healthcare.